**Every Claude Managed Agents example I've copied has only `permission_policy` inside `default_config`, so I assumed that's all it takes. Can it also control whether tools are on?**

Yes, `default_config` takes `enabled` too. It is the object of toolset-wide defaults on the `agent_toolset_20260401` entry (the built-in agent toolset), and it accepts `enabled` and `permission_policy` side by side. In the raw JSON you send to `POST /v1/agents` under the `managed-agents-2026-04-01` beta, that looks like this:

```json
{
  "type": "agent_toolset_20260401",
  "default_config": { "enabled": true, "permission_policy": { "type": "auto" } }
}
```

`"enabled": true` makes tools available by default. The `auto` policy means a tool call can pause for your approval. Exceptions for individual tools go in the separate `configs` array on the same entry.